**5 years or 30 days: how long Anthropic keeps Claude Code data on personal plans**

Thirty days is how long Anthropic holds Claude Code data for a Free, Pro, Max, or Ultra subscriber who has not allowed data use for model improvement. Allowing that use lengthens the period to 5 years. A subscriber is not locked into either choice and may revisit it whenever they like. The place to do so is the privacy settings page at claude.ai/settings/data-privacy-controls.